For the next turn to use a summary in place of the long history, the client has to return that summary to the Claude Messages API; this step is mandatory. Storing everything in `response.content` under the assistant role is the simplest route. Each later call carries the same beta and edit. The piece being returned is the `compaction` block from threshold compaction (beta). A Python SDK function that does this on every turn:

```python
def send(client, messages, user_text):
    messages.append({"role": "user", "content": user_text})
    response = client.beta.messages.create(
        betas=["compact-2026-01-12"],
        model="claude-sonnet-5-6",
        max_tokens=16000,
        messages=messages,
        context_management={"edits": [{"type": "compact_20260112"}]},
    )
    messages.append({"role": "assistant", "content": response.content})
    return response
```